Imagine a code-review assistant that handles many separate tasks, each in its own session, always with the same setup. That setup does not have to be redefined for every run. The model, system prompt, tools, MCP servers and skills are captured once, and all of those sessions point to the result by ID. In the Claude Managed Agents beta, this create-once, reference-by-ID object is called an agent.